**I test prompts in the Claude Console Playground before shipping them. Since it's the same organization as our API traffic, those sessions generate Access Transparency events too, right?**

They don't. The Playground in the Claude Console is not a covered surface. Access Transparency writes an `anthropic_access` event to the Compliance API Activity Feed when Anthropic personnel view content from a covered surface, such as the Claude API at `api.anthropic.com`, and coverage is decided surface by surface.

Several other Claude products sit outside it as well. Claude for Enterprise (claude.ai seats) and Claude for Work are not covered. The consumer plans, Claude Free, Pro, Max and Ultra, are not eligible.